**Q: I uninstalled my VPN client from my Mac last week, so it can't be why Claude Code fails to connect, right? Curl reaches the Claude API fine.**

It still can be. On macOS, a VPN client that was disconnected or uninstalled can leave a tunnel interface or a routing rule behind. That leftover is one of the things to check when `curl -I https://api.anthropic.com` succeeds but Claude Code can't connect to the API.

Run `ifconfig` and look for stale `utun` interfaces, which are the tunnel interfaces such a client can leave:

```bash
ifconfig
```

Then open System Settings and remove the VPN's network extension.